Scanned delivery slips sit in a folder on a warehouse developer's laptop, and she needs to get their contents into a request to Claude. What she is missing is a way to turn a file on disk into a string.

Base64 encoding does that: it represents binary data as text. In Python there are four steps. Open the file in binary mode with `"rb"`, read it, encode the bytes with `base64.b64encode`, and convert the result to a string with `.decode("utf-8")`. The Claude Cookbook vision best-practices notebook (May 8, 2024) wraps the steps in one helper:

```python
import base64

def get_base64_encoded_image(image_path):
    with open(image_path, "rb") as image_file:
        binary_data = image_file.read()
        base_64_encoded_data = base64.b64encode(binary_data)
        base64_string = base_64_encoded_data.decode("utf-8")
        return base64_string
```

The returned string goes into the `data` field of an image content block sent with the Anthropic Python SDK.